Signing up alone did not earn the referrer anything: the invited person also had to send Claude at least one message, and the Claude.ai account had to be that person's first, created through the referral link. Every unique invitee who met those conditions added an entry, and no user could collect more than 100. These were the entry rules of Anthropic's Claude 4 Invite Sweepstakes in 2025.